Kenji writes bioinformatics pipelines and does most of his work with Claude Code. A labmate showed him Claude querying scientific databases in the Claude Desktop App after a few clicks under Settings > Extensions, and he wants those tools in his own setup.

The labmate was using ToolUniverse, an integration that gives Claude a library of 600+ vetted scientific tools. The "Browse extensions" and "Install" clicks are the route for the Claude Desktop App, where ToolUniverse is a desktop extension. Claude Code users take a different path: they follow the ToolUniverse guide for Claude Code. When Kenji wants the technical details of how the integration works, or more about accessing it, the place to look is ToolUniverse's MCP Server Documentation. The source code is also available on GitHub.